Every setup token that you obtained for an MCP tunnel install in Claude Enterprise should end up revoked when you finish moving to the certificate authority (CA) that setup added. Ask an Owner or Primary Owner to do it on the tunnel's page in claude.ai, under **Setup tokens**; a token that was revoked earlier needs no action. Helm installs have one more item to remove, any `tunnel-setup` Secret. On a research preview tunnel, these instructions are valid from release 3.0.0.